Running an old release of Claude Code in the terminal is one way for a developer to work without your Enterprise Admin Console settings. A release that lacks the organization sign-in disregards those settings, and `enforceAnthropicSignIn` has no effect on it either. Unless the computer also runs Claude Desktop on your provider, where the key shouldn't be set, you can limit this through the computer's managed settings with `requiredMinimumVersion`.